# Briefing for organisers: one API key for a whole room

A room running Anthropic's "Ship Your First Managed Agent" workshop usually shares a single Anthropic API key. The workshop app, which creates resources on Claude Managed Agents, keeps attendees' work apart by name.

**Handles.** On first run each attendee receives a handle such as `ada-4f2c`, saved in `.sre-state.json`. Anyone who wants to pick their own sets `SRE_HANDLE` in `.env`. The handle appears in the name of every agent, environment, skill and memory store, and where the API accepts metadata the resource is tagged with it as well.

**Restarts and cleanup.** Resource IDs are stored in the same `.sre-state.json` file and reused, so a restart creates nothing new. Running `python cleanup.py` deletes only the resources listed in that attendee's own state file, and the README advises trying `--dry-run` first.

**What handles do not protect.** The README is direct on this point: "A shared key is still a shared key." Whoever holds it can read or delete anything it can reach. Organisers are advised to:

- create the key in a workspace used only for the workshop,
- set a spend limit,
- delete the key afterwards.

**Rate limits.** All agents run on `claude-opus-5-5`, but each has its own model setting. `SRE_COMMANDER_MODEL` and `SRE_INVESTIGATOR_MODEL` in `.env` change the incident commander and its investigators separately. According to the README, `claude-haiku-5-5` investigators are faster and cheaper, which helps when everyone draws on one key's rate limit.